# Questions about replies that stop early (Anthropic Python SDK, beta)

Each answer assumes that `resumption` is enabled and the `resumption-2026-10-08` beta is in use. A message thread, also in beta, is a conversation kept on the server and created with `client.beta.messages.thread(...)`.

**How does code detect a block that was cut off?**
In `client.beta.messages.stream()`, check the `content_block_stop` event. `event.incomplete` is `True`, and `event.content_block` holds an `incomplete_*` type such as `incomplete_tool_use`. On the message, the block sits in `incomplete_content` and is left out of `content`.

**Will users see the same text twice after a resume?**
The resumed response does repeat the cut-off block's output, but those events are marked with `replayed` set to `True`, and `.text_stream` leaves them out.

**How is an unfinished thread reply continued?**
Call `thread.send()` without any messages. If the stop happened in `thread.tool_runner()`, the tool loop over the thread, call `thread.tool_runner()` again instead.

**Can a runner from `client.beta.messages.tool_runner()` be continued like that?**
No. That runner does not expose its thread.

**Which tools run when a runner resumes the turn?**
The turn's earlier tool calls run too, although they do not appear in the message that the runner yields, and this happens even after a `break`. One exception exists: calls that were in the `deferred_tool_calls` of an earlier runner on the same thread when you left its loop early.

**What if only some of those calls should run?**
Finish the turn with `send()`, then find its calls in `thread.messages` and answer them yourself.